# External browsing in the Claude Code desktop app

The Claude Code desktop app has a Browser pane where a person can open web pages and where Claude can use its tools to read or act on them. An organization that wants no external sites in that pane uses the setting `disableBrowserExternalNavigation`. The key belongs only in managed settings, which are the settings an organization deploys. The desktop app reads it, and the terminal CLI ignores it. It is unset by default, so external browsing is on.

When the key is `true`, the effect depends on where a person is working:

| Place in the desktop app | Result |
| :- | :- |
| External sites in the Browser pane | Off for people and for Claude |
| Localhost dev server previews in the Code tab | Keep working |
| Built-in browser in Cowork and chat | Off for people and for Claude |
| Browser pane HTML previews in SSH and WSL sessions | Open, but don't run scripts |
| Files pane in SSH and WSL sessions | Opens HTML files as code (Claude Desktop v7.37095.0 or later) |

A developer who builds a web app in the Code tab can therefore still preview a local dev server. A developer in an SSH session sees an HTML preview whose scripts never execute.

This key restricts humans as much as it restricts Claude. For the narrower goal of letting people keep browsing external sites while Claude's tools stay off those pages, the managed key `browserExternalPageTools` is the one to set instead.